An architecture practice wants its staff to work with Microsoft 365 from Claude. Tomás, the IT administrator, configured the local Microsoft 365 connector in Claude Desktop on third-party (3P), but his firewall permits only the hosts that he exported from the app's **Egress** section, and the connector doesn't work.

That exported list can leave out the local connector's hosts, so Tomás has to add them himself. When the local Microsoft 365 connector is configured, the perimeter firewall must allow `login.microsoftonline.com`, `graph.microsoft.com`, the tenant's own SharePoint and OneDrive hosts, and the wildcard `*.svc.ms`. This traffic is HTTPS on port 443. For GCC High and DoD, the hosts are given separately, in the network hosts step of the local connector's setup. The remote Microsoft 365 connector has its own list of required hosts.